A contract stored in SharePoint, Box, Egnyte or a contract lifecycle management (CLM) system can be handed over for review as a link, and the same goes for other document systems. Uploading a PDF, DOCX or other document file also works, as does pasting the text into the conversation. If the user supplies nothing, Claude is instructed to ask for the contract. These input rules belong to the review-contract skill of Anthropic's Legal Productivity Plugin, which is called like this:

```
/review-contract <contract file or URL>
```